"Modernizing Legacy Code with Claude Code" is an on-demand Anthropic webinar that deals with modernization programs as well as tooling. Its topics include why such programs fail and what changes when agents do the work. The presenters also share lessons drawn from real-world enterprise modernization programs, and some of those programs took place in regulated industries.